The `tool_choice` types `any` and `tool` are the two forms of forced tool use, in which a request requires the model to call a tool. Claude Fable 5.2 (`claude-fable-5-2`) does not support forced tool use. A Claude API request to this model that sets `tool_choice` to either of these types fails with a 400 error.